**My plugin connects to an outside service that needs an API key. I plan to keep the key in an environment variable instead of the config file. Is that the recommended approach?**

Yes. Using environment variables for credentials is one of three security best practices in the create-cowork-plugin skill, found in Anthropic's knowledge-work-plugins GitHub repository. The full set is:

- Use environment variables for credentials.
- Use HTTPS for remote servers.
- Use least-privilege tool access, meaning that components get only the tools they need.

For MCP servers, the component type that integrates external services and is configured in `.mcp.json`, the skill also says to document the required environment variables in the plugin's README.